A purchasing clerk runs a task that compares supplier prices. Claude edits her spreadsheet files without interruption, but in the browser it still asks before working on site after site. She assumes something is broken.

Her organization runs Claude Desktop on 3P (third-party mode) with `skipApprovalsEnabled` (since version 20.3155.0), which allows the "Skip all approvals" mode for tasks. Claude in Chrome has extra conditions in that mode. It stops asking about most websites only if the `autoModeEnabled` key is `true` and the model supports Auto mode, the mode where Claude decides which actions need approval.

Her administrator checks both points. An unset `autoModeEnabled` does not meet the condition, because the value must be `true`. Even with both conditions met, the change covers most websites and not all, and skipping approvals can put organizational data at risk.